On a chart of start and end times, the last stage of a subtitle-checking job sits idle for a long stretch. The streaming service's developer concludes that his own tool handler is slow and opens the file to rewrite it.

He should hold the edit. The job is a dynamic workflow run in Claude Managed Agents (beta), driven by a workflow the agent wrote. Timings record when each phase and thread ran, but they don't reveal what the workflow made them wait for. Before improving a finished run's quality, cost or speed, read its workflow, even if the timings look conclusive or the change is in client code.

He begins with what costs no paid turn: the phases in `workflow_run.created`, each thread's first input, and the `system` of workflow-defined agents. Then he asks the agent to print the workflow, a paid turn that returns its own copy.